Adopting user profiles on Claude Platform has no effect of its own on billing or pricing. Their basic job is to let Anthropic separate each end customer's Claude API requests from the rest of an organization's traffic. They take on a second job only for organizations that use Linked billing, where the user profile also identifies which customer is to be billed.